**Where to get Claude's spreadsheet sidebar**

A person on any paid Claude plan who wants Claude working alongside their spreadsheets should look on Microsoft AppSource. The listing to find there is titled Claude for Microsoft 365, which differs from the name of the tool being installed. That listing is the install route for Claude for Excel, which shows up as a sidebar able to read every tab and formula in a workbook.